Each time a batch is bottled, a home-brewing assistant on Claude Fable 5.1 writes its own recap and moves on to the next recipe. The developer has heard that home-made summaries break Claude's reasoning and wonders whether she must rebuild this step.

She doesn't, provided no old turns travel along. Preserved thinking checks the thinking blocks you send back against the conversation that produced them. A request holding only the recap and the next instruction, together as one user message, sends no earlier thinking, so the thinking Claude produces afterward is valid. In Python:

```python
recap = "Batch 12: pale ale, bottled, slightly too bitter."
messages = [
    {"role": "user", "content": recap + "\n\nPlan batch 13 with less bitterness."}
]
```

Keeping earlier assistant turns after the recap changes the outcome: their thinking would fail the check, because her summary replaced the messages it came after.